**Q: Quickest way to get the page count and all the text from a PDF in Python, per the research-agent demo's `pdf` skill?**

Use the pypdf library. The quick start of the `pdf` skill in Anthropic's claude-agent-sdk-demos research-agent reads the file like this:

```python
from pypdf import PdfReader, PdfWriter

# Read a PDF
reader = PdfReader("document.pdf")
print(f"Pages: {len(reader.pages)}")

# Extract text
text = ""
for page in reader.pages:
    text += page.extract_text()
```

`PdfReader("document.pdf")` opens the document, and `len(reader.pages)` gives the number of pages. The loop walks through `reader.pages` and appends the result of `page.extract_text()` to one string, so `text` ends up holding the text of every page in order. The import line also brings in `PdfWriter`, although this snippet only reads.